PDF.net, a Claude marketplace plugin that edits PDFs in place, has four tools whose names refer to an editor:

- `open_pdf_document_editor`
- `describe_editor_pages`
- `apply_editor_command`
- `open_in_web_editor`

They are among the 20 tools that the plugin provides. The edits that its listing mentions are changing text, fixing dates and filling forms.